Two community skills on a compliance analyst's laptop have nearly identical names. She means to switch off one of them and worries that a typo will silence the wrong one before she notices.

A confirmation step in the legal-builder-hub plugin, from Anthropic's claude-for-legal repository, gives her the chance to catch that. The plugin's `/disable` command turns off a community skill by renaming its `SKILL.md` to `SKILL.md.disabled`, along with `hooks/hooks.json` if the skill ships hooks. One of the `disable` skill's safety rules is "Confirm before renaming": Claude is told to show the paths and get an explicit `yes` first.

In practice she runs `/disable` with the skill's name, reads the paths that Claude displays, and checks that they belong to the skill she intended. The instructions allow the rename only after she answers `yes`.